# Troubleshooting: finding out why something failed in a Claude Agent SDK session (TypeScript)

**A very large conversation ends with an API error.** The API has a 32 MB limit. Version 0.3.229 of the Claude Agent SDK for TypeScript changed what happens when a conversation's messages alone exceed it: the turn ended with `terminal_reason` `"api_error"` where it had previously reported `"image_error"`. Confirm the cause in the `StopFailure` `error_details`, which reads `"request_body_over_limit: …"`. Handling code that still waits for `"image_error"` in this situation will miss the failure.

**A run stops after the service was overloaded.** Look at `api_error_status` on the result message. Version 0.3.223 began including `api_error_status: 529` when a run failed through repeated 529 overload responses. Test that field and drop any logic that matches the message text.

**A tool call was denied although nobody answered a prompt.** Check whether the session is bare headless, meaning it was started with `-p` or through SDK `query()` without `canUseTool`. Version 0.3.223 made these sessions emit a `system/permission_denied` stream event when a tool call is auto-denied, so the stream shows the denial.

**Fast mode is off.** Read `fast_mode_disabled_reason`. Version 0.3.219 added it to both result messages and init messages so that a host application could explain to its users why fast mode is off.

If one of these fields or events is missing, compare the installed SDK version with the version named in the entry.